A prototype lab-notebook assistant was built on the Claude API with Claude Mythos Preview, and it asks Claude to condense the chat after each experiment. The institute now wants it moved to Claude Models on Google Cloud (Google managed), and the developer wonders whether the condensing step survives the move.

That step uses on-demand compaction, a Messages API beta in which a request with the `compaction` parameter returns a signed summary block instead of a reply. Claude Mythos Preview is supported for it on the Claude API. It is absent from the list for Google Cloud, whether Anthropic managed or Google managed, and for Microsoft Foundry (hosted on Anthropic). On those three platforms, the supported Mythos models are Claude Mythos 5.2, 5.1 and 5, and the supported Fable models are Claude Fable 5.2, 5.1 and 5. The developer can pick one of these and keep sending the `compact-2026-09-04` beta header.